# Upgrade checklist: behavior that changed in Claude Code 2.1.89 and 2.1.92

Anyone moving Claude Code from an older version past these two releases should check the items below.

- [ ] **Look for `cleanupPeriodDays: 0` in settings.json.** Before 2.1.89, that value silently disabled transcript persistence. From 2.1.89 it is rejected with a validation error.

- [ ] **Decide whether you want thinking summaries.** Interactive sessions stopped generating them by default in 2.1.89. This entry in settings.json restores them:

```json
{
  "showThinkingSummaries": true
}
```

- [ ] **Stop using `/tag` and `/vim`.** Version 2.1.92 removed both commands. To turn vim mode on or off, go to `/config` → Editor mode.

- [ ] **Expect edits without a prior `Read` call.** Since 2.1.89, the `Edit` tool works on files that were viewed through `Bash` with `sed -n` or `cat`, so a separate `Read` is not required first.

- [ ] **Watch for a new Bash warning.** Also since 2.1.89, the Bash tool warns when a formatter or linter command modifies files that were previously read. The purpose is to prevent stale-edit errors.

- [ ] **Learn where auto mode denials go.** In 2.1.89, denied commands started showing a notification and appearing under `/permissions` in the Recent tab, where `r` retries them. For automated handling, the `PermissionDenied` hook fires after denials by the auto mode classifier, and returning `{retry: true}` from it tells the model that a retry is allowed.